**Where the proxy's cloud identity must not manage VMs or run code**

The cloud identity of Claude Code's self-hosted Agent Proxy is the AWS or Google Cloud identity that sessions' calls run as when they use an `aws_credentials` or `gcp_access_token` entry. Don't let it manage VMs, deploy code, or run code in any AWS account or Google Cloud project that has one of these:

* the proxy
* the proxy's identity
* the proxy's secrets
* a runner
* the orchestrator